**Checklist: securing the tools that defenders build**

Several projects in "Seven security projects for defenders to start now," the December 2026 article by Anthropic Cybersecurity Lead Michael Moore, create resources that would also help an intruder. Moore attaches safeguards to each.

**Agents that investigate**
- They need read access to source code, asset inventory, service ownership, network topology, change records and past incident reports, because logs alone don't show whether an event matters.
- An attacker would value that combined access. Give every agent its own identity and restrict it to the sources it needs.
- Treat whatever an agent reads in logs as untrusted input.
- As an example of practice, Moore says Anthropic's human analysts can query all security-critical logs in natural language, and each investigation can be audited for exactly what Claude examined.

**The logs**
- Logs can be compromised or altered. Protect observability infrastructure at least as strongly as your most critical systems.
- Prepare backup plans for the day it is compromised or can no longer be trusted.

**The estate map** (the current map of all assets)
- Agents keep it accurate by reconciling cloud accounts, identity providers, endpoint detection and response (EDR) data, network scans and code repositories, plus findings from investigations. It can live in an existing cloud object store, git repository or database.
- Limit who and what can read it, since it could show an attacker where to go next.
- Store a versioned backup outside core infrastructure.

**Services and deployed agents**
- Authenticate and authorize every request between services as if it came from the internet.
- Isolate services by workload identity, with network segmentation as a backstop.
- Deny egress (outbound traffic) by default.
- Hold deployed agents to that standard too: own identities, narrow permissions and a sandbox.